**Why a remote session can show no tags**

Several different situations look identical when a Claude Enterprise integration reads tags (labels such as a cost code) on remote sessions through the Claude Compliance API. The session may simply be untagged. It may instead be part of a project, be stored under a customer-managed encryption key, or come from an organization that lacks eligibility for tags, among other cases. Any of these can produce an empty object in the `tags` field:

```json
"tags": {}
```